`user.define_outcome` is a Claude Managed Agents session event that, according to the README of Anthropic's Deal Desk starter app, declares what done looks like for a session. The README says the grader then emits `agent.outcome_evaluated` events, and the Deal Desk UI renders these as the graded investment thesis. Workshop participants send the event with `client.beta.sessions.events.send()` from the steer route, `app/api/steer/[id]/route.ts`, as part of TODO 3.